Swapping a hyphen for an underscore does not get a reserved header name accepted by the Claude API: `x_forwarded_for` is read as `x-forwarded-for` and refused, since `_` counts as `-` for this check. Refused names include, for example, `host`, `cookie`, `user-agent` and those beginning with `anthropic-`, `content-`, `proxy-` or `x-forwarded-`. The check is applied to the `headers` map of a telemetry destination, the beta resource for OpenTelemetry export.